Claude plugins, groups of files that teach Claude how to do a specific job, are available on every paid plan. Those plans are Pro, Max, Ultra, Team, and Enterprise. Some plugin features carry narrower conditions: selecting Share to give a plugin to specific people is offered on Team and Enterprise plans.